**Showing a buyer the financing picture**

Total debt, the leverage ratio and the credit rating tell a buyer what a company's financing picture looks like, which is why S&P Global's tear-sheet skill treats them as standard in a banker's profile. Claude is instructed to report total debt, cash and equivalents, net debt, net debt / EBITDA and the S&P credit rating, drawing on balance sheet figures that it has already pulled. Where the rating is unavailable, that row is dropped. The figures appear just under the financial summary, in the compact Capital Structure sub-table of the IB/M&A tear sheet.